**Two engineers at my company both use Claude on Microsoft Foundry, yet they disagree about which models can auto-compact. Who's wrong?**

Possibly neither. Microsoft Foundry comes in two hosting variants, and each has its own model list for threshold compaction, the feature that summarizes older context automatically at a token threshold. Microsoft Foundry (hosted on Anthropic) lists 17 models. Microsoft Foundry (hosted on Azure) lists 7. In both variants the feature is in beta and runs through the Messages API.

Ask each engineer which variant they use. Claude Opus 4.7, for example, appears on the Anthropic-hosted list and is missing from the Azure-hosted one, while Claude Opus 4.8 appears on both lists.